The restore commands on a fitness app engineer's screen contain `<database>` and `<role>`, and he doesn't remember which names his coaching-agent deployment uses. His first idea is to guess from the list of databases on the server.

For self-hosted Claude Managed Agents on Kubernetes, guessing isn't needed. The connection string names both values, and it lives in the server values file. Look at `migrate.database.url` first. If that isn't set, use `database.url`.

Two edits prepare the string for use from his own machine. He leaves out any password, because the command prompts for it. If the string includes a certificate path, he points that path at a copy of the certificate on the machine where he runs the command. For the load itself, he also changes the database in the string to `<database>_restored`, the second database that receives the backup.